Choosing which documents to display and then placing their content into the chat context are tasks that application code can carry out itself. Claude's interface does this in its "Add from Google Drive" feature. The pattern, in which the app governs the fetching and use of data, corresponds to the Model Context Protocol (MCP) server primitive called resources.